Someone without legal training who needs a US patent attorney should look for one registered before the USPTO; elsewhere, the relevant patent office register serves that purpose. Trademark practitioners worldwide appear in a directory kept by INTA. The general starting point is a regulator's referral service: a US state bar, the SRA or Bar Standards Board for England and Wales, or the Law Society for Scotland, Northern Ireland, Ireland, Canada and Australia. This guidance appears in the non-lawyer gate of `/ip-legal:infringement-triage`, from Anthropic's claude-for-legal repository.